The funding-digest skill, which belongs to the partner-built S&P Global plugin in the anthropics/financial-services repository and produces a one-slide funding recap, gives subsidiaries special handling. It names DeepMind, GitHub, Instagram, WhatsApp, YouTube and BeReal as examples of subsidiaries that have zero independent funding rounds. Such companies are to be noted in context as "acquired/subsidiary" and must not be reported as having "no activity."